A team that adds one of Anthropic's pre-built Claude plugins, such as Sales or Finance, will find that its skills are generic templates out of the box. Getting output that follows the team's own way of working takes plugin customization, in which Claude reworks those skills around the team's tools, standards, and reference material. Customizing suits a workflow that a pre-built plugin already handles. For a workflow that the pre-built set leaves uncovered, the alternative is building a new plugin from scratch.